**Q: I administer our company's Claude Enterprise plan. When did we get access to the browser inside Cowork, and where do I control it?**

Claude Cowork's built-in browser became available on Enterprise plans on August 26, 2026, the day Anthropic announced it. From that date, Enterprise admins could turn it on for their organization. You manage it in Organization settings → Cowork → Built-in browser. The feature is a browser that opens in the side panel of the Claude desktop app, where Claude navigates, reads, clicks, and types on websites. Enterprise timing differed from that of Pro, Max, Ultra, and Team plans, which were to receive it over the week after the announcement, on by default.